`cleanupPeriodDays` can be set in several places, and Claude Desktop v5.11492.0 (2026-11-12) changed which value the app follows, listing the change under Code. A value set on the computer in Claude Code's managed settings began to count under two conditions: server-managed settings set none, and the person's own value, 30 days by default, was not shorter. Third-party deployments were left out of this change.